**Isn't any automated ticket classifier a black box? My support team won't trust routing they can't question.**

Many traditional ML models do offer little insight into how they reach a decision, so the concern is fair for them. It applies less to ticket routing built on the Claude API, because Claude can give a short explanation of each classification it makes. Those explanations serve two purposes for a support team: they help people trust the automation, and they help the team adjust it when needed. An agent who doubts a ticket's category can read the brief rationale for it. Needing explanations for classification decisions is one of the key reasons to choose Claude over traditional ML.